To have a member's access in a Claude Enterprise organization come entirely from their group membership, three things are usually put in place. Permission sets are defined, those sets are attached to groups, and the member's own role is switched to "Custom." The permission sets are called custom roles, and creating them, assigning them to groups, and then setting members to "Custom" is the typical workflow for using them.